**Reference files for outreach-composer**

The outreach-composer skill in Anthropic's small-business plugin lists five reference files. `shared/voice-profile.md` holds the owner's voice and is shared by every skill that writes in their name. `reference/sequence_patterns.md` covers structure and cadence by scenario. `reference/slop_test.md` is the checklist that catches machine-written copy. `reference/output_template.md` shows how sequences are presented for approval. `reference/gotchas.md` describes the failure modes that get owners to stop using the skill.